**`user_location` and the two values the API checks**

`user_location` is an object on the `web_search` entry of the agent toolset in Claude Managed Agents (beta header `managed-agents-2026-04-01`). It has the same fields as the Messages API parameter of that name, and its job is to localize search results.

```python
{
    "name": "web_search",
    "user_location": {
        "type": "approximate",
        "country": "US",
        "timezone": "America/Los_Angeles",
    },
}
```

The Python entry above uses two validated fields. An unsupported `country` is rejected with a message ending in `user_location.country: not a country the search provider supports`. A `timezone` is rejected unless it is a valid IANA time zone name.